`"claude-opus-5-6"`, `"claude-fable-5-2"`, `"claude-sonnet-5-6"` and `"claude-haiku-5-5"` are the model ids to choose among in Claude API Go code. The first is Claude Opus 5.6, the default unless something else is specified. The second, `"claude-fable-5-2"`, answers a request for Fable or for the most powerful model. The last two are the current-generation picks when a cheaper tier is wanted. Each one is written as a plain string in the Go SDK:

```go
Model: "claude-fable-5-2",
```